**Deleting someone from Test users revokes their tokens instantly, right? I was going to rely on that to rotate testers in and out.**

Don't count on that. When you remove an address from the **Test users** list of a Sign in with Claude OAuth app, tokens that your app already holds for that person might keep working until they expire. Removal isn't a guaranteed instant revocation.

The list controls who can sign in while the app is in testing, and it holds up to 10 people. A person who is no longer listed sees a message that the app is in testing at the next sign-in attempt. Plan your rotation on the assumption that earlier tokens may outlast the removal. Signing in with Claude is a Beta Service, so behavior can change.